**Q: A colleague has sketched an advisor design that pairs two Claude models. What should I ask them to measure it against?**

Ask for the effort curve of a single model. Effort is the Claude API parameter that controls how much a model thinks, calls tools, and checks its own work, and sweeping it comes before adding a second model.

Take a sample of your real traffic and run it at two or three effort levels on one model. Keep every level in its own session, since changing top-level effort mid-session invalidates the prompt cache and skews the results. Plot score against cost for each level. That curve is the baseline for any multimodel strategy, so your colleague's two-model design is only worth adopting if it beats the curve.